**Q: Claude built a PowerPoint with a Skill and I have the file's ID. I believe I fetch it with `client.files.content(file_id)`, correct?**

No, the Skills cookbook in anthropics/claude-cookbooks marks `client.files.content(file_id)` as wrong. Skills generate files and return `file_id` attributes, and the cookbook's CLAUDE.md says to download each file with `client.files.download(file_id)`. That method is GA (generally available) in Anthropic SDK 2.x, and `client.beta.files` still works. Information about a file comes from a separate call, `client.files.retrieve_metadata(file_id)`.

```python
content = client.files.download(file_id)
metadata = client.files.retrieve_metadata(file_id)
```